**Where a design system's most important rules belong**

A brand rule that Claude must apply to every design and slide deck in Claude Desktop on third-party (3P) shouldn't depend on a listed skill, because Claude may not always use those skills. It belongs in the file that Claude reads in full every time, alongside the brand's voice and look. That file also points Claude to everything else in the design system folder, with paths such as `tokens.json` or `fonts/AcmeSans-Regular.woff2`, and it should be brief. The file is `README.md`. Design systems work in Claude Desktop 5.11492.0 or later.